# Decision guide: running `ant apply` in the claude-quickstarts self-hosted sandbox demos

`ant apply` is the `ant` CLI command that turns the files of a demo in `managed-agents/self-hosted-sandboxes/` (anthropics/claude-quickstarts) into Managed Agents resources. It creates them from `agents/*.md`, `environments/*.yaml` and `memory_stores/*.yaml`, and stores their IDs in `./claude-lock.json`.

**Which directory should it run in?**

- For a poller demo (`docker/`, `docker-memory/`, `archil/` or `openshell/`), use that demo's own directory.
- For a webhook-started provider (`cloudflare-containers/`, `cloudflare-worker/`, `daytona/`, `modal/` or `vercel/`), use `webhook-demo/`, which declares the one agent and one environment that all five share. After that, follow the provider's README for setup, deployment, registering the `session.status_run_started` webhook in the Console, and testing. Keep the environment key and webhook secret in the provider's secret store, never in a repository file.
- The top-level `self-hosted-sandboxes/` directory is never correct. An apply from there descends into the poller demos and creates their resources too, and the lockfile it writes is found first by all the directories beneath it.

**Which flags fit the situation?**

- To see the plan beforehand, run `ant apply --dry-run .`.
- Without a terminal to answer the confirmation prompt, run `ant apply --yes .`.

**What if a file was edited afterwards?** Run the command again. It updates the existing resources in place as a new agent version.

**What if it prints `refusing to apply`?** A resource has been changed or archived in the Console. The command prints its reason, and the directory's runbook instructs Claude to show that reason to the user before turning to `--force`.